Two sections of the ip-legal plugin's profile, as listed by `/ip-legal:customize` in Anthropic's claude-for-legal repository, are IP practice profile and Risk posture. IP practice profile sets which IP types are in scope (patent, trademark, copyright, trade secret, design) and the practice orientation: prosecution, transactions, enforcement or in-house portfolio. Risk posture takes one of three values, conservative, middle or aggressive, and covers what each means for clearance thresholds, freedom-to-operate (FTO) opinions and cease-and-desist escalation.